On Claude Platform, beta headers are values sent with a request to use experimental features and new model capabilities before they join the standard API. Thinking titles, the status lines that the Messages API streams while Claude reasons, are one such feature, and their header is `thinking-display-titles-2026-12-01`. In the Python SDK it goes in the `betas` list of `client.beta.messages.stream`. Asking for `"titles"` as the `thinking.display` value without it returns a 400 error.